Copying the shape of an attach call to write a detach call gives the wrong argument order for Claude Managed Agents session resources in PHP. Attaching and listing lead with the session ID. Detaching leads with the resource's own `sesrsc_` ID, obtained when the resource was added, and names the session afterwards. With the Claude PHP SDK's beta namespace, keep the object returned by `add` and pass its `id` first to `$client->beta->sessions->resources->delete()`, followed by `sessionID:`.

```php
// $resource is the return value of resources->add()
$client->beta->sessions->resources->delete(
    $resource->id,
    sessionID: $session->id,
);
```